A dog groomer cannot remember what one charge was for, so she asks to set it aside and finish the month. She worries that it will vanish before her accountant sees it. In the month-end-prep skill of Anthropic's small-business plugin, open items that the owner deferred should appear in the Action Items sheet and not be silently dropped.

The close packet is the final artifact an owner files or shares with their accountant. The skill has Claude hold at the Step 6 gate until every flag is acknowledged, and an explicit deferral such as "mark that as 'to review later'" counts as acknowledgment, just as resolving the flag does. Once all flags are resolved or deferred, the packet can be exported, and her deferred charge should be listed in its Action Items sheet as an open item.